**Now that Zoom has GraphQL, there's no reason to start a new project on the REST API, is there?**

There are several. The GraphQL reference in the partner-built Zoom plugin (in Anthropic's `knowledge-work-plugins` repository) recommends Zoom's REST API in five situations. Choose REST when you need access to all 600+ endpoints, because GraphQL coverage is incomplete. It is also the recommendation for simple CRUD (create, read, update, delete) applications and for projects that require HTTP caching. A team that is unfamiliar with GraphQL is another reason to stay with REST. The last case is when production stability is critical, since the Zoom GraphQL API is in beta.